**`stored_at` isn't in my Activity Feed data. Did my export drop a field?**

*I'm porting the sample Security posture rules, and I can't find `stored_at` or `allowed_user_ids` in any activity.*

Nothing was dropped. The sample Security posture detection rules for the Claude Compliance API use three kinds of names. Most are the Activity Feed's own field names, such as `type`, `status`, `actor.type` and `created_at`. The name `stored_at` stands for the time when you stored an activity, so map it to the storage time that your security information and event management (SIEM) system keeps. Any other name is your own list or alias. For example, `allowed_user_ids` is a list that you keep in the SIEM, holding the `user_id` values of the people who manage attestations on your security controls.